**Q: Doesn't the Claude Cookbook RAG evaluation fail any answer that isn't worded like the reference? My pipeline paraphrases a lot.**

No. In the recorded end-to-end evaluation of the Claude Cookbook "Retrieval augmented generation" guide (July 2, 2024), the judge model, Claude 3.5 Sonnet, graded on substance rather than wording. A generated answer was marked correct when it kept the critical information and did not contradict the reference answer. Rephrasing, extra detail and omitted supplementary details were all tolerated.

One answer about the Prompt Generator tool passed even though it left out the reference's context on the Claude iOS app and the Claude Team plan, since the judge called those details supplementary. A critical omission was treated differently: an answer that missed one of two main ways to specify API parameters was marked incorrect.